`cache_control` is what a Claude API request uses to set up prompt caching, a feature with defined cache durations and pricing benefits. Using it well takes attention to two things: what invalidates the cache, and how the timing of concurrent requests matters. Prompt caching also supports pre-warming, which has a limit worth knowing in advance, because it rejects certain things. Details and implementation examples are at `https://platform.claude.com/docs/en/build-with-claude/prompt-caching.md`.